**Q: Stacking filters in agent view: possible?**

Yes. In Claude Code's agent view (research preview, opened with `claude agents`), begin the dispatch input with `a:`, `s:`, `n:`, or `o:` and add further filters separated by spaces. These match agent name, state, session name or first prompt (`n:` needs v2.1.287 or later), and result text. The list keeps only sessions that match all of them:

```
s:blocked a:reviewer
```

That input lists the `reviewer` sessions that are waiting on you.

While a filter is active, any groups you collapsed expand to show their matches, and one match is selected, so `Enter` opens it. To remove the filter, clear the input; those groups then collapse again.